**I teach a course on JDK 17 and want students to run Anthropic's Java samples. What edits will they have to make?**

Two mechanical edits are enough. The samples for the Anthropic Java SDK are written as JDK 25 compact source files (JEP 512), a format with a bare `void main()` entry point and `IO.println()` for output. On an earlier JDK, students place the body inside `public static void main(String[] args)` within a class, and replace `IO.println(...)` with `System.out.println(...)`.

```java
import com.anthropic.client.AnthropicClient;
import com.anthropic.client.okhttp.AnthropicOkHttpClient;

public class Demo {
    public static void main(String[] args) {
        AnthropicClient client = AnthropicOkHttpClient.fromEnv();
        System.out.println("Client created");
    }
}
```

The Claude API calls themselves stay untouched, because the SDK supports Java 8 and later and its calls are identical on every supported JDK.